**`tool_use_result` and structured data in the Python Agent SDK**

`tool_use_result` is the field from which a Python Claude Agent SDK application can read a tool's structured data. For that, the tool's result must include `structuredContent`, an optional JSON object, returned from one of two kinds of server:

- A standalone MCP server that you run separately and connect to.
- An in-process `mcp.server.Server` object passed in an `McpSdkServerConfig`, which requires Python Agent SDK 0.2.140 or later.

An `@tool` handler can't supply it, because that decorator forwards only `content` and `is_error`.